Maintenance coordinators at a property-management firm want an agent that looks up replacement parts online, reads supplier pages, edits work-order files and clicks through an old desktop program. The developer assumes that going through Google Cloud means building each ability by hand.

On Claude Models on Google Cloud (Anthropic managed), the Anthropic-run Claude API reached through a Google Cloud project, the Messages API already offers these tools. The web search tool and web fetch tool (both with dynamic filtering) cover the lookups, alongside web domain restrictions. The text editor tool, bash tool and code execution tool cover files and scripts, and the computer use tool and browser use tool cover the clicking. The memory tool, the tool search tool and custom tools, including async tools, are available too.

Three items are in beta: the advisor tool, the browser and computer use SDK toolsets, and memory tool helpers.